Comment-blocking data-handling settings, such as those of a HIPAA-ready Enterprise plan, can alter what people see on the Security posture page in claude.ai. When an organization cannot save comments, someone attesting to a security control gets no comment box and is asked for no answer. A comment is the written answer saved with an attestation. Any comments that were saved before the settings applied are hidden by the page, yet Anthropic still stores them.